# Configuration review: a Claude Tag rollout plan

An engineering lead proposed this setup for Claude Tag (Claude working in Slack channels, on Team or Enterprise plans). Review comments follow each item.

**Proposal: give every connection write access from the start.**
Reverse this. Read-only connections across the tools teams use are the sound first-day default. Add write access per team's access bundle (the package of connections, repositories, domains, and plugins attached to a place), only where Claude Tag should be making changes, and revisit it as trust builds.

**Proposal: add a domain entry for a service on port 8443 so Claude Tag can post updates to it.**
Three corrections apply. The entry needs the port along with the host, since the service isn't on 443. It allows read requests alone until someone changes its methods. It also attaches no credential, because a domain only lets the host through.

**Proposal: leave the channel's `Environment` unset and review only the channel's page.**
An unset channel can still run sessions on a cloud environment chosen on its workspace or on the Slack page, the organization-wide root. Several Advanced settings likewise offer `Inherit`, which follows the level above. Review those pages too, now and whenever this channel differs from its siblings.

**Proposal: keep one required review on the main branch.**
One review still forces a human approval, as the Claude GitHub App authors Claude Tag's pull requests. That human could be the requester, though: GitHub blocks only the author, and the asker was the author only under Legacy, the earlier Claude in Slack. Require two approving reviews, and dismiss stale approvals on new commits.